**I've used Claude Code for ages. Can I check a plugin from the terminal before submitting it, even though it was made in a claude.ai chat?**

Yes, provided Claude Code is installed on your machine. After Claude exports the plugin you made with **Create with Claude** in claude.ai or the Claude desktop app, download the zip, unzip it, and run this command on the folder:

```
claude plugin validate
```

Running it belongs to the step where you check the manifest (`plugin.json`) and README ahead of submitting to Anthropic's directory. That step also includes comparing the manifest with the "Write the manifest" guidance, because Claude may add unused fields and leaves placeholders such as your name for you to fill in.